The editors of a trade newsletter share a Slack channel with Claude. Over several months, different writers have told Claude their own style preferences, and the managing editor, Hana, wants one house style that wins when those preferences disagree with it. So far she has been pasting the style rules into each new thread.

Claude Tag has a better place for them: the **Channel instructions** field on the channel's Configure page on claude.ai. That field holds standing guidance for the channel, and it outranks channel memory, which is the set of facts Claude saves while working there.

Hana opens the page from the **Configure** link in the footer of any Claude reply and enters the rules in **Channel instructions**. She can edit it as a channel member who belongs to the Claude organization, unless an admin has restricted editing to admins.